# Get Chat Project Usage in the Claude API

The Claude API has an endpoint named Get Chat Project Usage, which reports activity project by project. Anthropic documents it under the beta organization analytics API, on the reference page titled "Projects" at https://platform.claude.com/docs/en/api/beta/organization/analytics/apps/chat/projects.

An endpoint is identified by an HTTP method and a path. Here the method is GET, the HTTP method for retrieving data, and the two together read as follows:

```
GET /v1/organizations/analytics/apps/chat/projects
```

The path narrows from left to right. It opens with `/v1/organizations/analytics`, continues through `apps` and `chat`, and ends at `projects`, which is the unit that the results are broken down by.

Anthropic describes the operation in one sentence: "Get per-project activity for a given day, with cursor-based pagination." That sentence sets out three properties. The activity is reported per project, so it is separated by project. The period covered is a given day. The results are paginated, meaning that they are delivered in pages, and the pagination is cursor-based. A cursor, in general API usage, is a marker for a position in a set of results, which a client uses to continue from where the previous page ended.